A rare-disease researcher hopes to learn about a variant that very few people carry. He wonders whether querying a large genomic and clinical dataset through Claude will show him individual participants, and whether a tiny group will come back as a number at all.

For the Helix GenoSphere plugin, the Claude marketplace listing is explicit: "All responses are aggregated and statistically de-identified, with small groups suppressed to protect participant privacy." The statement is the listing's own claim, and it covers every response, whether a gene-level carrier count or a patient count for a medical concept.

In practice he should expect group-level answers about the Helix GenoSphere™ participants, of whom the listing counts more than 500,000. If the group he asks about is small, he should plan for it to be suppressed. The stated reason is the privacy of the people who take part in the dataset.